**Q: On a screen share, my teammate's Foundry portal had totally different menus from mine. Same product? Where does each of us deploy Claude?**

Same product, two layouts. The **New Foundry** toggle in the Microsoft Foundry portal decides which one you see.

With the toggle on, select **Discover** in the upper-right navigation and then **Models** in the left pane to find a Claude model. Existing deployments are under **Build**, then **Models**.

With the toggle off, you're in the classic layout. Use **Model catalog** in the left pane to find and deploy a model. To view deployments and their endpoint details, open **Models + endpoints** under **My assets**.